**Full allowlist of adaptive thinking models, first-party API**

*Writing validation that rejects unsupported models before the request goes out. How many are there, and which?*

On the Claude API there are 18, and the list is the same for the Messages API and Managed Agents. Adaptive thinking is the mode in which Claude decides per request whether and how long to think. By family:

- **Claude Haiku:** 5.5
- **Claude Sonnet:** 4.6, 5, 5.5, 5.6
- **Claude Opus:** 4.6, 4.7, 4.8, 5, 5.5, 5.6
- **Claude Fable:** 5, 5.1, 5.2
- **Claude Mythos:** Preview, 5, 5.1, 5.2

Model IDs follow the pattern of `claude-opus-5-6`, `claude-haiku-5-5` and `claude-mythos-preview`. Don't reuse this allowlist for cloud platforms such as Amazon Bedrock or Claude Platform on AWS, which list fewer models.